To find gaps in its budget labels, a landscaping firm's developer scrolls through the Claude cost export by eye, hunting for lines that name a project but show no job code.

The Usage and Cost Analytics API can do the hunting. Job codes here are project tag values, and reports by project and project tag are in beta (header `analytics-usage-cost-2026-08-24`). Filtering for usage with no value lists only the rows that lack a tag value.

A row with a project ID and no tag value holds usage from a time when the project had no value for that tag. An upgraded project whose tags weren't copied is one example.

Timing matters as well. If someone changed a project's tag recently and the report shows the previous value or none, check the report again later.